The Parameter Fixation Strategy reference in Anthropic's bio-research plugin breaks two of its strategic questions into sub-prompts that help a scientist pick one project choice to keep fixed. "What can you prototype quickly?" asks which test article could be built rapidly, which experimental conditions enable an early go/no-go decision, and what gives the fastest feedback. "What are people around you unusually good at?" covers lab expertise, core facility capabilities, collaborator strengths and the scientist's own unique skill combination.